The agent inside a public library's help chat needs to know whether a book is on the shelf, and only the library's own catalog server can answer that. The developer has the lookup running and has been pasting the answer back as an ordinary chat message.

Claude Managed Agents has a dedicated event for this reply. A custom tool is a tool that the developer's own code runs, and its output goes back to the session as a `user.custom_tool_result` event. In the Anthropic Python SDK, the event is sent with `client.beta.sessions.events.send`:

```python
client.beta.sessions.events.send(
    session_id=session.id,
    events=[
        {
            "type": "user.custom_tool_result",
            "custom_tool_use_id": "sevt_abc123",
            "content": [{"type": "text", "text": "Two copies are on the shelf."}],
        }
    ],
)
```

Here `session.id` identifies the running session, `sevt_abc123` stands for the ID of the tool call being answered, and the text block holds the catalog's answer.